Chapter 05 of Anthropic's Enterprise AI Transformation Guide is titled "Building an AI-first enterprise: real-world examples from Anthropic." It addresses companies that want to move past AI experimentation and build AI-native operations. Its argument is that the most dramatic gains come from reimagining entire workflows around AI capabilities, and that isolated use cases deliver less. The chapter illustrates this with examples of how Anthropic's own teams, including Engineering, Sales and Finance, work with Claude.